**Q: A teammate is nervous about removing a channel from Claude Tag. I told her the Slack messages themselves survive. Was I right, and what does get deleted?**

You were right: the channel in Slack and its messages are unchanged. What the Remove Slack Channel endpoint of the Claude API beta, DELETE `/v1/organizations/claude_tag/slack_channels/{id}`, deletes is on the Claude Tag side, in two stages. The channel's stored settings and its Bundle Targets are deleted at once. Then, in the background, the channel's sessions and their transcripts, its memory, its routines and the artifacts published from it are deleted too. None of it can be restored, so her caution has a basis.